Forty game studios share one dialogue-writing tool built on the Claude API. On Monday, a single studio's requests start getting refused, and the tool's founder worries that the whole customer base is about to go dark.

The tool creates a Claude Platform user profile for each studio, and inference requests carry that profile's `uprof_` ID. Anthropic can place an enforcement action on one profile, meaning either a restriction or a ban. For as long as the action stays open, Anthropic can refuse some or all of the inference requests carrying that ID. Requests from the other thirty-nine studios aren't affected by it.

To see whether an action is open, the founder retrieves that studio's profile with `GET /v1/user_profiles/{id}` and reads `enforcement_status` and `enforcement_actions`. On Claude Platform on AWS, those two fields don't always report actions.